**`▸ plugin panel hidden` in Claude Code**

This dim row means the band, the area above the prompt where mods draw, is collapsed. Pressing Ctrl+X then Ctrl+A collapses it (or the keys you bound instead), as does clicking `[-]` on its first row in fullscreen rendering. It remains collapsed until you expand it or start Claude Code again. Meanwhile, no hotkey or `action` binding presses any of its buttons. To expand it, press the keys named in the row, Ctrl+X then Ctrl+A by default, or click the row in fullscreen rendering.